To simulate a person choosing **Continue with Claude** on your test server, start by connecting that server in Claude as a custom connector. You then need the URL of your authorization endpoint; if it redirects immediately, the browser's network panel shows it. Edit the URL, reload it, and, where your site has its own **Continue with Claude** page, press that page's button. The edit that triggers sign-in with Claude (beta) is one appended parameter:

```text
https://auth.example.com/authorize?response_type=code&client_id=CLAUDE_CLIENT_ID&...&idp_hint=claude
```

`CLAUDE_CLIENT_ID` is the client ID that your server uses for Claude.